**Q: Our agents talk to each other over MCP, and one slow agent stalls all the others. Did the tasks design cover this?**

It did. SEP-1686, the Model Context Protocol Tasks proposal created 2025-10-20, cited an internal Amazon multi-agent system for customer question answering. Slow agents there caused cascading delays, because agents had to wait for their peers to finish, which prevented parallel processing.

The proposal supported this case by enabling host applications to implement background polling for select tool calls without blocking agents. Tasks are the pollable wrappers around requests that make this possible. SEP-1686 records the experimental feature in the `2025-11-25` specification, and the draft specification moves tasks into the `io.modelcontextprotocol/tasks` extension (SEP-2663).